**How do I get Claude Code to read a page on our intranet, `http://wiki/`, or something I'm running locally?**

Have Claude use `curl` through the Bash tool, which can reach local and intranet servers. For example:

```bash
curl http://localhost:3000
```

WebFetch is the wrong tool for these addresses, since it refuses URLs whose hostname contains no dot before making any request. If Claude tries WebFetch first, you can usually let it continue. The refusal says `WebFetch cannot fetch localhost or other hostnames without a dot. To reach a local server, use Bash with curl instead.`, which points Claude to the route that works.